**I'm new to this. My support agent just looks things up in a product glossary kept in a memory store. Which access level should that session get?**

Give it `read_only`. When you attach a memory store (beta persistent memory in Claude Managed Agents) to a session, the two access levels to weigh are `read_only` and `read_write`. A session that only consults shared reference material, like your glossary, has no need for `read_write`.

Reserve write access for the sessions that actually add new memories. Doing so makes it easier to work out where a store's growth comes from, since fewer sessions can be the cause. That matters because each store is limited to 10,000 memories, and creating new ones fails once a store reaches that count.